**Q: Metabolomics in Claude Science: just HMDB, right?**

No, there are two metabolomics skills in Claude Science, each a pre-built Python skill that Claude can use to query a public database once it is enabled. `hmdb-database` does cover the Human Metabolome Database. It looks up any of 220K+ human metabolites and returns properties, biomarker associations, NMR/MS spectra and pathway membership.

The other skill, `metabolomics-workbench-database`, works against Metabolomics Workbench. It searches 4,200+ public metabolomics studies and RefMet nomenclature, and it runs m/z lookups. Reach for `hmdb-database` when you want details on a human metabolite, and for `metabolomics-workbench-database` when you want public studies, RefMet names or an m/z lookup.